**`client_assertion` block for Microsoft Entra**

The `client_assertion` block in the `oidc` section of `gateway.yaml` gives the Claude apps gateway a private key and certificate for authenticating to an identity provider. Combined with an Entra issuer, it authenticates the gateway to a Microsoft Entra tenant with a certificate:

```yaml
oidc:
  issuer: https://login.microsoftonline.com/<tenant-id>/v2.0
  client_id: <application-id>
  token_endpoint_auth_method: private_key_jwt
  client_assertion:
    private_key_pem: ${file:/etc/gateway/idp-client.key}
    certificate_pem: ${file:/etc/gateway/idp-client.crt}
```

The gateway server must run Claude Code v2.1.284 or later, and `client_secret` must be left out or the gateway won't start.